The header `managed-agents-2026-04-01` applies to Claude Managed Agents and must accompany the use of web domain restrictions in that API, where the feature is in Beta. Those restrictions are the `allowed_domains` and `blocked_domains` lists placed on the `web_search` and `web_fetch` entries of the agent toolset. The Messages API supports the same two fields with Available status, and no beta header is listed as required for them there.